Why can't every organization send requests to a Mythos model, even though batch prices are published for it? Availability depends on being verified by Anthropic first. The route is an application to the verification program that fits the intended use case, for example the Cyber Verification Program. Models gated in this way are called limited-access models, and among those priced on the Message Batches API they are Claude Mythos 5, Claude Mythos 5.1 and Claude Mythos 5.2.